Claude Fable 5.2, Claude Fable 5.1, and Claude Fable 5 are Covered Models with the status "Generally available." A Covered Model is a Claude model that Anthropic has designated for additional safeguards because of its capabilities. All three Fable models are offered in the same five places: the Claude applications, Claude Platform, Amazon Bedrock, Google Cloud Agent Platform, and Microsoft Foundry.